While testing a long-running migration agent, a QA analyst named Mei wants to see where in the transcript the conversation was compacted. Her dump shows only user and assistant turns, and her branch for a third kind of message never runs.

`getSessionMessages()` in the TypeScript Agent SDK reads messages from a past session, and by default it leaves system messages out. The boolean option `includeSystemMessages` defaults to `false`. Setting it to `true` also returns system messages, such as compact boundaries, alongside the user and assistant messages. A message with `type: "system"` appears only when that option is `true`.

```typescript
import { getSessionMessages } from "@anthropic-ai/claude-agent-sdk";

async function systemMessages(sessionId: string) {
  const messages = await getSessionMessages(sessionId, {
    includeSystemMessages: true
  });
  return messages.filter((msg) => msg.type === "system");
}
```

With the flag on, Mei's filter has system entries to match.